"Old messages just roll off by themselves, right?" asks a product manager reviewing the design of a fitness coaching chatbot. The expectation comes from using Claude in a chat app, and the engineering plan includes nothing for long histories.

That behavior belongs to chat interfaces. Products such as claude.ai can also manage the context window on a rolling "first in, first out" basis, where the oldest content is the first to leave. Standard Claude API requests work differently: each user message and assistant response accumulates, earlier turns are preserved completely, and each turn's input holds the whole history plus the new message.

A coaching conversation that continues for months over the API will therefore approach the context window limit. The plan should include server-side compaction, the primary context management strategy on the Claude API for long-running conversations.